**Q: With async tools in Claude Managed Agents, when is the ball in my court for a tool call? We run a self-hosted sandbox, if that matters.**

The term for this state is that the call "waits on you." A call waits on you for as long as it needs a confirmation or a result from your application. Your setup does matter: in a self-hosted sandbox, a call also waits on you while it needs that from your worker.

In a session with async tools (beta), the agent can keep working while calls run, but your side has to answer each call that waits on you when its event arrives.